**Q: Which databases does the claude-for-legal `/clearance` skill search, and how would I know where a hit came from?**

That depends on what you have connected. Anthropic's ip-legal skill reads `## Available integrations` in your practice profile, `~/.claude/plugins/config/claude-for-legal/ip-legal/CLAUDE.md`.

With a trademark search connector (Solve Intelligence, Descrybe or any MCP exposing TM-registry search), it runs a preliminary search across the relevant classes and jurisdictions. It records the search date and scope: which registries, which classes, exact-match vs. fuzzy, and whether a design search was done.

With a legal research connector (CourtListener, for case law and TTAB decisions), it sweeps for reported disputes involving the mark or a close variant.

In both cases, every result is attributed to its source.